**Q: Can I put a username and password in the address when I point Claude Code at a WebSocket?**

No. To start a WebSocket watch with Claude Code's Monitor tool, you give Claude a `ws://` or `wss://` URL, and that URL has three restrictions: it must use ASCII characters only, it can't have embedded credentials, and it can't contain whitespace.

A well-formed URL isn't automatically allowed, either. Claude Code denies URLs that point at a private, link-local, or cloud-metadata address. Without a `Monitor` allow rule you're prompted before Claude opens the socket, except in auto mode, where the classifier decides unless an ask rule applies.